Claude's memory is shared in both directions between Chat and Claude Cowork: what Claude remembers from chats is available to a Cowork task, and what comes up in a Cowork task carries back to chat. The sharing only works when Cowork runs in the cloud, since Cowork sessions that run locally on the user's computer don't use memory. Claude Duet, a research preview for Pro, Max, and Ultra plans, also uses and adds to the same memory.